A translation agency's new hire is asked to connect Claude to the glossary server. A colleague set up a similar connector for project tracking a year ago, and it is in daily use. The new hire is about to paste the setup commands exactly as written.

Those commands for the Claude Enterprise MCP tunnel stack use the name `mcp-tunnel`, and the colleague's install already has it. Reusing that name can replace the running stack, so the existing install should be left untouched.

The glossary install gets a name of its own, such as `mcp-tunnel-3`. From then on, the new hire substitutes `mcp-tunnel-3` for `mcp-tunnel` in each step and command aimed at the new install, both during setup and in later work. The substitution applies to that install only, and commands for the older one keep the original name.